The Workload Identity Federation rule for a Claude Platform MCP tunnel Helm install (research preview) lets the chart's setup component authenticate to the Tunnels API. Create it after registering the cluster's OIDC issuer. For release name `mcp-tunnel` in namespace `mcp-tunnel`, its fields are:

| Field | Value |
| --- | --- |
| Subject | `system:serviceaccount:mcp-tunnel:mcp-tunnel-setup` |
| Audience | `api.anthropic.com` |
| Scope | `workspace:manage_tunnels` |